After a systems engineer at a museum adds one rule permitting the Claude Office add-in on documents labeled General, colleagues report that it no longer runs on anything else. His statement was the first `allow` for `addin.access` on `open_file`, and in `access_policies` the first `allow` for an `(action, resource type)` pair flips that scope to default-deny. Only files matching an `allow` pass.

The add-in's other evaluation rules explain how to repair it. Statements OR together, and identifiers within a resource OR together, so he can admit another sensitivity label by adding its GUID:

```json
"identifiers": [
  { "type": "mip_label_guid", "equals": "<general-guid>" },
  { "type": "mip_label_guid", "equals": "<public-guid>" }
]
```

A matching `deny` still beats a matching `allow`. An empty `identifiers` array never matches. Writing label names into `description` changes nothing, because that field is inert prose shown in UI copy and telemetry and never matched.